**Worked Example: Choosing Claude Models for a Furniture Marketplace**

An online furniture marketplace wants Claude to handle four jobs: answering shoppers in chat, describing thousands of seller photos, running the listing and order logic, and planning a seasonal catalog reorganization.

**Step 1: Check capability.** The photo job needs image analysis and the others need text generation. This does not narrow the field, because Claude Opus, Claude Sonnet and Claude Haiku share Claude's core capabilities, including text generation, coding and image analysis.

**Step 2: Find the jobs ruled by speed.** Shoppers in chat expect instant replies, and the photo queue is a high-volume workload. Real-time user interaction and high-volume processing that needs the fastest possible responses are the two cases that call for Claude Haiku, so both jobs go to it.

**Step 3: Find the job ruled by intelligence.** The catalog plan involves many constraints that affect one another. Claude Opus has Claude's highest intelligence and is designed for sophisticated reasoning and planning. The team accepts its moderate latency and higher cost for this one job.

**Step 4: Place the core logic.** Listing and order handling is the main business logic, which goes to Claude Sonnet.

| Job | Model family |
|---|---|
| Shopper chat | Claude Haiku |
| Photo descriptions | Claude Haiku |
| Listing and order logic | Claude Sonnet |
| Catalog planning | Claude Opus |

The result follows a pattern that many teams use: several Claude models inside one application, each part tuned to its specific requirements, with total cost and performance managed across the whole.